**Questions about the Foundry scope in the Claude Office add-in**

*Which `entra_scope` does the add-in use for keyless Foundry sign-in?*

It uses `https://cognitiveservices.azure.com/.default`. Keyless means that users authenticate to Foundry with their own Microsoft Entra identity instead of the resource's static key.

*Why that scope?*

The add-in signs in each user through Nested App Authentication against the customer's Entra app. This is a per-user delegated flow, and it pairs with the app's Azure Cognitive Services `user_impersonation` permission. The audience of that permission is `https://cognitiveservices.azure.com`.

*Microsoft's SDK and managed-identity docs show `https://ai.azure.com/.default`. Does Foundry reject it?*

No, a Foundry resource accepts both audiences. The difference lies in the sign-in flow. The `ai.azure.com` scope belongs to the credential-based SDK flow, meaning `DefaultAzureCredential`, `az login` or a service principal, and that flow doesn't use an app-registration delegated permission. For the add-in's per-user sign-in, the scope to configure is `cognitiveservices.azure.com/.default`.

*Does the Entra app have to expose its own API?*

It does not for keyless Foundry. The scope targets Azure's Cognitive Services resource, so what the app needs is the Azure Cognitive Services `user_impersonation` delegated permission.

*Can an Entra app registered for Claude Desktop be reused?*

Yes. Claude Desktop's Foundry sign-in requests this same scope, so an Entra app already registered for Desktop works with the add-in without changes.